Up to about 20 minutes can pass between an owner unsharing a Claude artifact and the end of the programs that its installed app started on another user's computer. The wait can run past that whenever Claude is unable to check access: while signed out, while offline, or while using a different organization. Any loss of access to an app has this effect under Claude Desktop's Install as app feature, which is in beta.